**Q: Our campaign is aimed at customers we already have. We want them to stay and use the product more. What does Anthropic's marketing plugin suggest tracking for that?**

Its campaign-plan skill calls this a retention/engagement campaign and lists five success metrics. Churn rate change measures the improvement in customer retention. Engagement rate tracks interactions with campaign content. NPS or CSAT change, meaning movement in Net Promoter Score or customer satisfaction score, shows satisfaction improvement. Upsell/cross-sell revenue captures expansion revenue. Feature adoption measures usage of the promoted features. Feature adoption also appears among the skill's metrics for product launch campaigns, where it refers to usage of specific launched features instead of promoted ones.